The `prompt` event of Inference hooks fires a single time for each governed inference request in a Claude Enterprise organization, and it does so before inference starts. It needs **Check prompts and tool calls**, on by default, and it gives the organization's AI security server the chance to allow or deny. A tool result on its way back to Claude is checked too, before Claude uses it. Claude's final response to the application isn't hooked today.